**What's a dependable teardown order for Claude Managed Agents sessions that launch workflow runs? Our cleanup passes some days and fails on others.**

End the runs before you touch the session. While a workflow run is open, an archive or delete call on a Claude Managed Agents (beta) session has no guaranteed outcome: it might go through, or it might come back with a 400 error. An `idle` status doesn't protect you, because a session can be `idle` with a run still open. The reliable order is:

1. Send a `user.message` asking the agent to stop its runs, or wait until each run has ended.
2. Wait for the session to be `idle`.
3. Archive or delete it.

A `user.interrupt` event can't replace the first step, since interrupting doesn't end a run.